**Reading a raw capture of a streamed Claude response**

A developer who logs the HTTP body of a Claude Messages API call made with `"stream": true` sees server-sent events (SSE) rather than one JSON document. The response comes in increments, with deltas for text, tool use and thinking. A typical entry from the middle of such a log looks like this:

```sse
event: content_block_delta
data: {"type": "content_block_delta","index": 0,"delta": {"type": "text_delta", "text": "ello frien"}}
```

The kind of event is written twice. The first line gives the SSE event name, and the JSON data repeats it in `type`. The closing `event: message_stop` follows the same rule. The `index` of 0 says which content block the fragment belongs to: the block that will sit at position 0 of the final Message's `content` array.

At the top of the log is `message_start`. It holds a `Message` object, but `content` is empty at that point. Below it, every content block is bracketed by `content_block_start` and `content_block_stop`, with any number of `content_block_delta` events between them. Near the bottom come one or more `message_delta` events, which report top-level changes to the final `Message`. The sequence ends with `message_stop`.

One request header changes what the top and bottom of the log contain. When the request was sent with the `thinking-binding-controls-2026-08-01` beta header, the `Message` inside `message_start` also has an `input_transformations` array. Should a server-side fallback occur partway through the stream, the final `message_delta` event delivers that array a second time, now with the entries of the model that served the response.